**Reading and inspection members of `browser_toolset_20260801`**

The `configs` object of `browser_toolset_20260801`, the Claude API browser toolset in the beta Messages endpoint (POST `/v1/messages`), maps member names to overrides. For page reading and inspection, the accepted member names include `read_page`, `read_console`, `read_network`, `get_page_text`, `find`, `screenshot` and `zoom`. Members are the individual parts of the browser tool family that this single `tools[]` entry declares. All seven keys are optional and nullable; a member's defaults hold whenever its key does not appear.